**Q: Can an agent in Claude Managed Agents get a second opinion from a model partway through a turn, without me stepping in?**

Yes. Give the session an advisor, which is a model that can be consulted mid-turn. You configure it inside the `multiagent` configuration, using this shape:

```
advisor: {type: "enabled", model}
```

The `type: "enabled"` part turns the advisor on, and `model` specifies which model serves as the advisor. Note the nesting: `advisor` is a key within `multiagent`, the same configuration that holds `workflows` when you enable background workflow runs.

Because consultation happens mid-turn, the advisor can be asked while the turn is still in progress. The feature uses consultation threads, and its delivery is either plaintext or redacted.